In Claude Managed Agents with self-hosted sandboxes (beta, header `managed-agents-2026-04-01`), the work queue statistics call and the work stop call belong to your monitoring or operations tooling. That tooling authenticates with your organization API key. Claiming work items and keeping them alive is a separate job, and the worker helpers run that loop for you. Your code therefore calls the stats and stop endpoints, but it does not call the claim and keep-alive endpoints directly.